Classic scope levels in Zoom OAuth decide both how far a scope reaches and who may authorize it. The partner-built Zoom plugin's OAuth skill lists three of them. A scope with no level suffix, such as `meeting:read`, covers only the user's own data, and any user can authorize it. The `:admin` level, as in `meeting:write:admin`, is account-wide and requires an admin role. The `:master` level, as in `user:master`, gives multi-account access, and only the account owner can authorize it.